**Hooks in Claude Code**

Hooks are the Claude Code tool for enforcing non-negotiable rules, meaning the rules that cannot be skipped. They also serve verification, because hooks can gate turns on real test results. The Claude Academy course Claude Code in Action covers both uses, the first under configuring Claude and the second under verifying and sharing.